**Code review: refresh error handling for Sign in with Claude (beta)**

The change under review handles failed token refreshes for users who approved offline access, the permission that lets our app keep its access. The pull request describes its behavior this way:

> On `invalid_grant`, mark the account "unlinked by user", keep the session active, and wait for Anthropic to confirm that the connection ended.

**Comment 1: the label claims too much.** A user unlinking our app is one cause of `invalid_grant`, but there are others. Clicking **Log out of all devices** on claude.ai can make the refresh fail this way. So can a refresh token that has expired or been replaced by a newer one. Please record the error code and use a neutral state such as "signed out".

**Comment 2: no confirmation is coming.** Anthropic doesn't notify apps when a sign-in connection, the lasting link between an app and a user's Claude account, comes to an end. The failed refresh is the information we get, so the handler has to act on it.

**Comment 3: the session shouldn't stay active.** After `invalid_grant`, treat the user as signed out and send them to sign in again with offline access. Offline access matters here, because a sign-in without it makes no connection and leaves any existing connection and its tokens unchanged.

**Comment 4: the desktop client stores its own tokens.** Where tokens are kept on each device, show a prompt and let the user begin the sign-in, since it ends their tokens on other devices.

Changes requested.